An old setup script for a dog-training tips service exports `ANTHROPIC_BASE_URL` to redirect Claude requests to a different address. Since the service moved to AWS, editing that line makes no difference, and its developer suspects a typo.

Nothing is misspelled. When the `ant` CLI (1.42.0 or later, newer for `ant apply`) targets Claude Platform on AWS, commands go to the AWS gateway, and neither `ANTHROPIC_BASE_URL` nor the `--base-url` flag is used. The gateway URL has its own override, available as the variable `ANTHROPIC_AWS_BASE_URL` or the flag `--aws-base-url`:

```sh
export ANTHROPIC_AWS_BASE_URL=<gateway-url>
ant models list

# or for one command
ant --aws-base-url <gateway-url> models list
```

He changes the script to export `ANTHROPIC_AWS_BASE_URL`. The AWS settings are not read by `ant beta:worker`.